**Design note: writing one CMEK runbook for two Claude products**

A team that runs both Claude Platform and Claude Enterprise may want a single runbook for customer-managed encryption keys (CMEK) in AWS KMS. The dialogs look alike, but the runbook should branch.

*Tooling.* For Claude Platform, the runbook can describe clicks in the Claude Console or a script, because the Admin API can add and attach the key in place of the Console.

*Adding the key.* In the Claude Console, the operator clicks **Add key** under **Encryption keys**, supplies a **Display name**, selects **AWS KMS**, clicks **Continue**, pastes the ARN into **KMS key ARN**, and clicks **Add**. Claude Enterprise starts elsewhere, at **Encryption keys** on the **Data and privacy** page under **Organization settings** in claude.ai. Its sequence uses the same fields and buttons, with one addition: the checkbox confirming that the operator has read the CMEK documentation is selected before **Continue**.

*Attaching the key.* Claude Platform places that checkbox later, in the attachment step. The operator selects the workspace in the dropdown menu at the top of the Data retention page, chooses the key under **Encryption key**, clicks **Save**, selects the checkbox, and clicks **Confirm**.

*Completion signals.* For a Claude Platform workspace, the first signal is the message **Workspace settings updated.** A second one comes from outside Claude: after the key takes effect, the cloud provider's audit log records the calls that Anthropic makes to it. On Claude Enterprise, the signal is **Encryption key configured.**